Some vulnerabilities and bugs are complex and involve several components at once, and traditional rules-based scanners cannot detect them. Finding such issues takes a tool that grasps how the pieces of code connect and that follows data as it flows from file to file and from one repository in a project to another. That holistic scanning is what Claude Security provides. It is built into Claude and offered in beta on Enterprise plans.